A `tool_result` block in a user message signals that the client is resolving a tool call from the turn in progress. Under task budgets (Claude API beta, header `task-budgets-2026-03-13`), such a message therefore continues the current agentic turn and its advisory token budget, and no fresh budget starts. Extra content next to the results, such as a `text` block, does not change the outcome.

```json
{
  "role": "user",
  "content": [
    { "type": "tool_result", "tool_use_id": "toolu_01", "content": "<npm audit output>" }
  ]
}
```